**How to change an agent's tools during a Managed Agents session**

In Managed Agents, a session holds its agent as a `BetaManagedAgentsSessionAgent`, a resolved definition captured as a snapshot when the session was created. Part of that configuration can be changed mid-session through the beta Sessions API, using an update described by `BetaManagedAgentsSessionAgentUpdate`.

Two rules apply before any request is sent. First, the update reaches only two fields, `tools` and `mcp_servers`. Second, it is a full replacement, so whatever array the client provides becomes the new value. Sending an array that contains only a new tool would leave the agent with only that tool.

To add an entry while keeping the existing ones, follow three steps.

1. Retrieve the session and read the current `tools` or `mcp_servers` array.

```
GET /v1/sessions/{session_id}
```

2. Modify that array in the client, keeping every entry that should remain and adding or removing the others.

3. Send the complete array back to the same path with `POST`, which is the Update Session operation.

```
POST /v1/sessions/{session_id}
```

The method matters at this path, because `DELETE /v1/sessions/{session_id}` deletes the session.

The list of tools is distinct from the question of what the agent does while those tools run. That is covered by the async tools setting, `BetaManagedAgentsSessionAsyncTools`, whose Enabled and Disabled variants state whether the agent can keep working and respond to messages during its tool calls. A client that reads this setting must tolerate variants it does not recognize, because the type is an open union.